Used to shell shorthand, an analyst named Kofi tried to hide two folders from commands Claude Code runs with a single line, `~/data/{keys,tokens}`. Both folders stayed readable.

Claude Code's `sandbox.filesystem` path lists, which govern what sandboxed commands can read and write, treat braces and parentheses as ordinary characters. Kofi's line describes one directory whose name is `{keys,tokens}`; it doesn't expand into two alternatives. Each folder needs an entry of its own in `denyRead`, the list that blocks reads:

```json
{
  "sandbox": {
    "filesystem": {
      "denyRead": ["~/data/keys", "~/data/tokens"]
    }
  }
}
```

The same rule holds in the other `sandbox.filesystem` lists, and it means a folder that really has braces or parentheses in its name is written just as it appears.